The support/field workforce scenario in the partner-built Zoom plugin's React Native Meeting SDK reference, part of Anthropic's knowledge-work-plugins repository, carries a warning: Android/iOS parity is not guaranteed. Settings for each platform are therefore tuned independently of one another. The app also gets runtime fallback handling, which covers feature flags that turn out to be unsupported.